Someone who has to send transactional email in large volume can ask Claude which APIs suit that job and what they cost. That scenario appears under the heading "Find an API by use case," with the sample request "I need to send transactional email at scale. Which APIs fit, and how do they price?" It is one of the uses shown on the Claude marketplace page for Jentic.